**"Weather", "WEATHER" and "weather" all match**

A description that opens with "Weather" is found by the lowercase pattern `"weather"`, as is any tool name or description containing the word in another case. Wildcards widen the reach: `"get_.*_data"` catches both `get_weather_data` and `get_user_data`. Alternation handles ordering, so `"database.*query|query.*database"` succeeds whichever word comes first. These searches are Python `re.search()` patterns and not natural language. Claude 4.5 and later models write them when a Claude API request includes the regex variant of tool search, `tool_search_tool_regex_20251119`.